`budget_tokens` belongs to the extended thinking form `thinking: {type: "enabled", budget_tokens: N}`, where `N` is a token budget for thinking. The Claude API has removed that form for Claude Opus 5.6, Claude Sonnet 5.6, Claude Opus 5.5, Claude Opus 5, Fable 5/5.1/5.2, Opus 4.8 and Opus 4.7, so each of them rejects it with HTTP 400. Adaptive thinking takes its place:

```json
{"thinking": {"type": "adaptive"}}
```